Some inputs include a phone number and some don't, yet the value must appear whenever it exists. On Claude Haiku 5.5 and other Claude 5.5-and-earlier models (Claude Mythos Preview included), an optional field listed early in a structured outputs schema can be skipped. A developer who keeps the field optional should place it after the required properties. The other fix has a cost: declaring `"type": ["string", "null"]` counts against the limit of 16 union-type parameters. That fix is to mark all properties as required and allow `null` for values the input might lack.